Updating HubSpot's internal AI enablement hub for the blog team now takes only as long as recording a Loom, according to the person who built it. A custom skill does the rest: given the pasted transcript, it produces a formatted walkthrough with the video linked automatically. During the build, reference material sat in a local folder within direct reach of Claude Cowork, which spared repeated uploads and the need to re-establish context. The workflow is that of Tim B., HubSpot's Principal AI Technical Specialist.